`/new-sdk-app` is a command in the Agent SDK Development Plugin (`agent-sdk-dev`), which lives in the anthropics/claude-plugins-official repository on GitHub. It guides Claude through creating a new Claude Agent SDK application. After all files are created and dependencies are installed, the command tells Claude to launch a verifier agent chosen by language: `agent-sdk-verifier-ts` for a TypeScript project and `agent-sdk-verifier-py` for a Python project. The verifier's job is to validate that the application is properly configured and ready for use.